**Worked example: diagramming a system with Eraser from Claude**

Suppose an engineer wants a diagram and a short technical document for an order-processing service. She has an Eraser account, and she adds Eraser from its Claude marketplace page, claude.com/marketplace/plugins/eraser, which carries an "Add to Claude" link.

*First request.* She writes out the system in ordinary sentences: a web front end sends orders to a service, and the service stores them in a database. Then she asks for a diagram. This matches a use that the Eraser listing describes, in which a person explains a system in natural language and their agent generates a complete diagram.

*Second request.* She shares the service's code and asks for a technical document. The listing states that rich technical docs can be created from code or from conversations, so her earlier discussion of the design could also have served as the starting material.

*Third request.* A week later the design gains a queue, and she asks Claude to revise the work. Updating is among the actions that the listing covers, alongside generating, creating and reading diagrams, documents and files in the Eraser workspace directly from Claude.

*Checking the result.* She opens the Eraser app to look at the diagram and the document. By the listing's account, all changes are saved to her Eraser account and are accessible from the app.